The monitoring dashboard at a professional sports league has a panel for things that run out. After the league connects its private fixtures server to claude.ai, the on-call lead asks which new items belong on that panel.

The connection is a Claude Enterprise MCP tunnel, which lets members use a private Model Context Protocol (MCP) server as a connector. Four items make up its tunnel credentials:

- The connect token, used by `tunnel-client` to connect out to Anthropic.
- The setup token, used by `setup` to add the certificate authority to the tunnel.
- The certificate authority (CA), which signs the proxy's certificate.
- The server certificate of the proxy, `mcp-proxy`.

Tokens and certificates carry expiry dates, and the league needs to track them. Scheduled runs of `setup` renew the server certificate, yet the panel should still list dates for both tokens and certificates.